**I'm a dispatcher, fairly new to Claude. Am I right that the Samsara MCP plugin covers dispatch things like routes and detention, and isn't just for the safety team?**

Yes, dispatch work is part of it. Samsara MCP is the Claude marketplace plugin that connects Claude to a Samsara account, and it lets users follow dispatch and routes. The same area of the plugin covers nearby assets, travel time, shipments, detention and dwell. As a dispatcher, you could ask Claude which assets are nearby or check on a shipment, and the answer would come from your organization's live Samsara data.